A support engineer called Giulia gets a ticket asking whether a new hire was added to the right team group. She has a terminal open and an API key, and she does not want to set up a project for a single check.

One curl command against the Claude API's List RBAC Group Members endpoint is enough. The API key travels in the `Authorization` header as a Bearer token, and the RBAC Group's ID goes in the URL. With `RBAC_GROUP_ID` and `ANTHROPIC_API_KEY` set as shell variables, she runs:

```bash
curl https://api.anthropic.com/v1/organizations/rbac_groups/$RBAC_GROUP_ID/members \
    -H 'anthropic-version: 2026-10-21' \
    -H "Authorization: Bearer $ANTHROPIC_API_KEY"
```

The members arrive in the `data` array, 20 per page by default, so she checks `has_more` if the new hire is not on the first page. Her employer must be a Claude Enterprise organization for the RBAC Groups API to be available.